**I assumed that once Claude Motion produces an animation, it's fixed, and changing one number means starting over. Is that right?**

No. According to Anthropic's Claude changelog, Claude writes Claude Motion animations as code, and that is the reason you can edit them afterward. The changelog says you can change any word, number, or timing. If a figure on an animated chart needs correcting, a label needs rewording, or one element should appear a little later, each of those is an edit to the existing animation. Claude Motion, which animates your own charts, text, shapes, and images, is generally available on Claude's Team and Enterprise plans.